**"Agent-scoped" MCP servers, defined**

Agent-scoped means that an MCP server belongs to the agent definition that declares it, and not to the session as a whole. In a Claude Managed Agents (beta) multiagent session, each saved agent's definition names its own servers and tools. Inline agents are handled differently. An inline agent is an unsaved agent defined at the moment work is handed out, so no definition exists for it, and it works with the MCP servers and tools of the agent that the session runs.